Ama Watanabe copied her standard Claude API request template, which sends only an API version and an authorization header, to create an access set for Claude in her company's Slack workspace. Before running it, she needs to know whether the template is enough.

It lacks one header. The endpoint she wants is Create Bundle in the Claude Tag API, `POST /v1/organizations/claude_tag/bundles`, where a Bundle is a named set of access Claude can use in a Slack channel or workspace. This endpoint is in beta, and every request to it must name the beta in the `anthropic-beta` header:

```bash
-H 'anthropic-beta: experimental-claude-tag-2026-10-21'
```

The value has to be exactly `experimental-claude-tag-2026-10-21`. Ama adds that line to her template alongside `anthropic-version` and `Authorization`, then sends a body containing the Bundle's `display_name`.